A hobbyist building a garden-planning chatbot wants last season's discussion condensed and this week's planting advice left intact. She finds that the capability is labeled beta and wonders how an app opts in to something that is not yet standard. Claude Platform uses beta headers for this. A beta header gives access to experimental features and new model capabilities before they become part of the standard Claude API. What she needs is keep-tail compaction, available on select models, and its required header is `compact-2026-09-04`. In the Python SDK, she calls `client.beta.messages.create` and lists the header in `betas`. The compaction request carries it, and so does the request that continues from the summary, shown here:

```python
response = client.beta.messages.create(
    model="claude-opus-5-6",
    max_tokens=8192,
    betas=["compact-2026-09-04"],
    messages=history,  # returned block, kept turns, new user message
)
```